**All-or-nothing session updates during a run**

No field is applied when a session update is refused for an open workflow run in Claude Managed Agents (beta). A workflow run is the server's background execution of a program the agent wrote. If a settings form submits several fields together and one is the session's `agent` (`Agent` in C# and Go), the 400 discards the rest, including `budget` (`Budget` in C# and Go). Leave `agent` out for now. Wait for the runs to finish or ask the agent to stop them, and send that field after each run reports `workflow_run.status_ended`.